The idle-return prompt was added in Claude Code 2.1.84 (March 26, 2026). It nudged users who came back to a session after 75 or more minutes to run `/clear`, reducing unnecessary token re-caching on stale sessions. That release also changed background bash tasks: one that appeared stuck on an interactive prompt surfaced a notification after about 45 seconds.